An inline agent is one that a workflow program defines itself. In Claude Managed Agents (beta), a workflow is a program that an agent writes to run many agents, and inline agents are its alternative to predefined agents, which you list in `predefined_agents` under the `workflows` setting (`predefinedAgents` in Java and PHP; `PredefinedAgents` under `Workflows` in C# and Go). Both kinds work the same way in two respects: each agent has its own session thread, and the program writes its prompt.